# Troubleshooting: Claude Tag won't add a GitHub Enterprise Server repository in a DM

**Symptom.** In a one-to-one direct message (DM) with Claude Tag, you name a repository on your organization's registered GitHub Enterprise Server host. Claude doesn't add it to the session, or it answers with a link.

**Background.** A bundle is where an admin grants repositories to Claude. For a registered Enterprise Server host, those grants aren't what a one-to-one DM uses. Claude goes through your own GitHub Enterprise account, as the person who sent the message, so finding the repository in a bundle doesn't explain or fix the problem.

**Check 1: Is your account connected?** When you haven't yet connected your GitHub Enterprise account on claude.ai, Claude's reply contains a link for doing so. Follow it and complete the connection. Then return to the DM and repeat the request to add the repository, because connecting alone doesn't add it.

**Check 2: Do you have push access?** Claude adds the repository only if your GitHub Enterprise account can push to it. Being able to view the code isn't sufficient.

**Check 3: Does the app installation cover the repository?** Your organization runs its own GitHub App on the instance, and that app's installation must include the repository you asked for.

Checks 2 and 3 must both pass. Push access to a repository outside the installation fails, and so does a repository inside the installation that you can't push to.